The `zoom-video-sdk-unity` skill in the Zoom plugin for Claude names three key sources. Its docs link is https://developers.zoom.us/docs/video-sdk/unity/, the Zoom Video SDK Unity documentation. For the API reference it gives https://marketplacefront.zoom.us/sdk/custom/unity/index.html. As a broader guide it points one folder up to `../SKILL.md`, the parent Video SDK skill file.